Hana is writing a cleanup script for a media company. Her draft removes every add-on that her deployment pipeline has no record of, including one left behind by an editor who resigned.

The call involved is Delete Plugin in the Claude API:

```
DELETE /v1/organizations/plugins/{plugin_id}
```

It permanently deletes a Plugin and every version it holds, exactly as when an administrator deletes it in claude.ai. The Plugin may belong to the organization or to a member, including a member who has since left the organization, so the former editor's Plugin can be deleted this way.

Her selection rule is the problem. Anthropic's documentation warns: "Do not delete a Plugin only because your pipeline did not create it: a member or an administrator might have added it in claude.ai." Because the deletion is permanent, Hana needs a better reason for each Plugin than its absence from her records.